**About to wrap our internal search MCP server so agents in our self-hosted sandbox can call it. Anything I should configure up front for when it stops responding?**

Set a timeout on the MCP client. In Claude Managed Agents, which is in beta, a self-hosted worker whose MCP client lacks a timeout can't turn a hung call into an error tool result until a backstop fires. How long that takes depends on the SDK:

| SDK | Backstop | Wait |
| --- | --- | --- |
| TypeScript | MCP SDK's default request timeout | About a minute |
| Python | Worker's tool call limit | 325 seconds |
| Go | Worker's tool call limit | 325 seconds |

If your search server normally answers within seconds, a short client timeout avoids that wait.